**Stopping `apt` from contacting `downloads.claude.ai` after going offline**

If `apt` still reaches out to `downloads.claude.ai` on a Linux device that moved to the offline package of Claude Desktop on third-party (3P), Anthropic's apt repository may still be configured. Deleting it is the last step of switching from the standard package, and it follows the install of an offline version no older than the one already on the device. This command removes the repository files:

```bash
sudo rm -f /etc/apt/sources.list.d/claude-desktop.list /etc/apt/sources.list.d/claude-desktop.sources /etc/apt/sources.list.d/claude-desktop-updates.sources
```